# Auth and meeting listeners compared: what they log and when they call the app

The Windows Meeting SDK guide in the partner-built Zoom plugin (`anthropics/knowledge-work-plugins`) shows two C++ listener classes, `AuthServiceEventListener` and `MeetingServiceEventListener`. Both pass control to application code through stored callbacks, and both test a callback for null before calling it.

| | Auth listener | Meeting listener |
|---|---|---|
| SDK method | `onAuthenticationReturn(AuthResult ret)` | `onMeetingStatusChanged(MeetingStatus status, int iResult)` |
| Stored callback | `onAuthComplete` | `onInMeetingCallback`, `onMeetingEnded` |
| Trigger | `AUTHRET_SUCCESS` | `MEETING_STATUS_INMEETING`, `MEETING_STATUS_ENDED` respectively |
| Logged on failure | `ret` | `iResult`, labeled as the error |

On the auth side, the constructor receives `void (*onComplete)()` and saves it in the private member `onAuthComplete`:

```cpp
void AuthServiceEventListener::onAuthenticationReturn(AuthResult ret) {
    if (ret == AUTHRET_SUCCESS) {
        std::cout << "[AUTH] Authentication successful!" << std::endl;
        if (onAuthComplete) {
            onAuthComplete();
        }
    } else {
        std::cout << "[AUTH] Authentication failed: " << ret << std::endl;
    }
}
```

The meeting listener reads its second parameter according to the status. When the status is `MEETING_STATUS_ENDED`, the log line presents `iResult` as the reason, and `onMeetingEnded()` then runs if it is set. When the status is `MEETING_STATUS_FAILED`, the same parameter is presented as the error.

Callbacks that trigger nothing can still print a line, which the guide recommends during debugging as a way to see when they fire. In its logging examples, `onZoomIdentityExpired()` writes to `std::cout` that the JWT token must be regenerated, while `onMeetingStatisticsWarningNotification(StatisticsWarningType type)` outputs `static_cast<int>(type)`.